**Q: A colleague says our BAA with Microsoft makes our Hosted on Azure Claude deployment in Foundry HIPAA ready. That's all we need, right?**

No, that agreement is one of three requirements. Claude in Microsoft Foundry is an eligible service for HIPAA readiness when you have:

1. A Business Associate Agreement (BAA) with Anthropic.
2. The HIPAA configuration enabled on the Azure subscription, which you request through your Anthropic account team.
3. A BAA with Microsoft, for deployments hosted on Azure.

Your deployment is Hosted on Azure, so the Microsoft BAA you hold satisfies the third item. The first two still have to be in place. Even with all three, HIPAA readiness doesn't cover Claude Code through Foundry, and it has other exclusions to check before you send protected health information.